Near year end, a portfolio manager wants to find holdings worth less than was paid for them, while her colleague wants proof that sales used up purchases in the intended order.

The tres-report-advisor skill in the TRES Finance plugin for Claude Code gives a different report for each. For tax-loss harvesting it recommends Cost Basis Stack Per Wallet (`COST_BASIS_STACK_PER_ACCOUNT`), which lists individual tax lots. She filters for lots with negative unrealized gains; the Unrealized Gain ($) column shows which lots are underwater.

For FIFO/LIFO verification (first in, first out or last in, first out), it recommends Cost Breakdown (`COST_BREAKDOWN_RAW_TRANSACTIONS`). That report shows which acquisition lot was consumed in each disposal, so the colleague can verify that the lot ordering matches the cost basis method.